**Unicode rules for memory locations on Amazon Bedrock**

At most 1,024 bytes, written in Unicode Normalization Form C: that is what Amazon Bedrock's beta Create a Memory endpoint in the Claude API requires of a new memory's location. Several kinds of character are barred from it, namely control characters, format characters, the line separator U+2028 and the paragraph separator U+2029. A memory is a text document inside a memory store, and its location is sent in the `path` body parameter, whose schema gives a minLength of 2 and a maxLength of 1024.